# Worked Example: Reviewing a Zoom Video SDK for Web Draft

A developer has joined a session, obtained `stream` from `client.getMediaStream()`, and written this draft:

```javascript
await stream.startVideo({ hd: true });
await stream.updateVirtualBackgroundImage('blur');
await stream.startShareScreen(canvasElement);
```

The Zoom plugin's Video SDK for Web guide, in Anthropic's knowledge-work-plugins repository, points to three corrections.

First, the draft assumes that optional features are available. The guide says to test support beforehand, so HD video waits on `stream.isSupportHDVideo()` and the blurred background waits on `stream.isSupportVirtualBackground()`. If the developer later adds a video processor for custom effects, `stream.isSupportVideoProcessor()` comes before `stream.createProcessor(params)`, and `stream.addProcessor(processor)` follows creation.

Second, the draft always hands a canvas to the share call. The right element depends on `stream.isStartShareScreenWithVideoElement()`, which means an HTMLVideoElement when the result is true and an HTMLCanvasElement otherwise.

Third, nothing displays other people's video. Rendering is event-driven, so the code needs a `peer-video-state-change` handler that reads `{ action, userId }`, appends the element from `attachVideo` on `'Start'`, and calls `detachVideo` in every other case.

```javascript
if (stream.isSupportHDVideo()) {
  await stream.startVideo({ hd: true });
}
if (stream.isSupportVirtualBackground()) {
  await stream.updateVirtualBackgroundImage('blur');
}
if (stream.isStartShareScreenWithVideoElement()) {
  await stream.startShareScreen(videoElement);
} else {
  await stream.startShareScreen(canvasElement);
}
client.on('peer-video-state-change', async (payload) => {
  const { action, userId } = payload;
  if (action === 'Start') {
    const element = await stream.attachVideo(userId, VideoQuality.Video_360P);
    container.appendChild(element);
  } else {
    await stream.detachVideo(userId);
  }
});
```